**Approval logic that checks only for a preceding `user` message**

An application that treats "a `user` message came just before this call" as approval has a gap when it uses async tools on Claude Platform. After Claude ends its turn, the application itself can send a message with that role holding only late results, which are tool results delivered well after their calls. No person typed it, so a payment or deploy that Claude requests in the following response has not been approved by that message.